**Wrong account, wrong region, or a copied setup file**

An unfinished AWS setup, a mismatched AWS account ID or region, or a setup file obtained outside the **Connect storage** dialog can each break testing of Amazon S3 customer-owned storage in the Enterprise Frontier Safeguards (EFS) beta. Correcting the account ID or region means deleting the storage destination and connecting another. A copied file may produce roles under names the test can't locate, so its fix also needs a new bucket name and the dialog's own file. Check these causes when the bucket passed previously or its roles lack fixed names, and **Test setup** reports "Anthropic could not assume the verify role".